The token exchange in the Zoom plugin's Team Chat OAuth setup example runs on the server side as a POST to `https://zoom.us/oauth/token`. It sends `grant_type=authorization_code` along with `code` and `redirect_uri`, and it authenticates with a Basic header built from the base64-encoded client ID and client secret. The example, from the anthropics/knowledge-work-plugins repository, gives it as Node-style pseudo-code:

```js
// POST https://zoom.us/oauth/token
// grant_type=authorization_code&code=...&redirect_uri=...
// Authorization: Basic base64(client_id:client_secret)
```